**Installing `champion-kit` from a terminal**

The Champion Kit plugin for Claude Code is listed in the `claude-plugins-official` marketplace. From a terminal it installs with one command:

```bash
claude plugin install champion-kit@claude-plugins-official
```

Inside a running session, `/plugin install champion-kit@claude-plugins-official` does the same job, and the plugin can also be found by browsing `/plugin > Discover`. After installation, the user starts a new session and types `/champion-kit:`. A local copy can be tried without installing by running `claude --plugin-dir ./champion-kit`.